**Six error codes for web search results (Claude Messages API)**

Code that handles web search tool errors from the Claude Messages API has six strings to cover. Two refer to size, `"query_too_long"` and `"request_too_large"`. Two refer to how much the tool is used, `"max_uses_exceeded"` and `"too_many_requests"`. The remaining pair is `"invalid_tool_input"` and `"unavailable"`. Together these values make up the type `WebSearchToolResultErrorCode`.